**Q: To avoid running a private root, I tried registering the root of a commercial, publicly trusted certificate vendor on our Claude Enterprise MCP tunnel. It got rejected. Is there a setting I missed?**

The rejection is expected behavior. Anthropic refuses a publicly trusted root as the certificate authority (CA) for an MCP tunnel in Claude Enterprise. When you bring your own certificates, the CA must be a private, self-signed root, and it must be dedicated to the tunnel. Switching to an intermediate CA doesn't solve it either: that type uploads without an error, but it also misses the type requirement, and each request fails when the tunnel has no other CA.